**Worked example: reading the scope of a triggered Smart Report**

The Compliance API endpoint `GET /v1/compliance/activities` returns activities in its `data` array. Below is an illustrative `claude_insights_report_triggered` entry, which marks the start of a Smart Report (an aggregate analysis of the organization's usage over a date range). The `actor` object and several optional fields are omitted, and the values are made up.

```json
{
  "type": "claude_insights_report_triggered",
  "report_id": "insr_01HX...",
  "scope_kind": "attribute",
  "scope_attribute": "department",
  "scope_attribute_values": ["Engineering", "Design"],
  "resolved_population": 140,
  "products": ["cc", "cowork"],
  "start_date": "2025-03-01",
  "end_date": "2025-03-31"
}
```

Begin with `scope_kind`. Its value `"attribute"` says that the population was scoped by a directory attribute. The alternatives are `"groups"`, `"whole_organization"` and `"unspecified"`, and events older than the field have no value.

Next, `scope_attribute` names the attribute, which is "department" or "cost_center". `scope_attribute_values` gives the selected values exactly as the directory carries them, as customer directory text. For a report that is not attribute-scoped, the first is unset and the second is empty. A report scoped to directory groups lists them in `scim_group_ids`, an array that is empty when the whole organization is covered.

`resolved_population` shows that the directory listed 140 accounts under those two departments at the moment of triggering. Whole-organization reports have no such count, and neither do events recorded before the field existed.

Finally, `products` limits this report to Claude Code ("cc") and "cowork". "chat" is another example of a surface, and an empty list would mean all products. The ISO 8601 dates in `start_date` and `end_date`, present when specified, make March 1 the first day covered and March 31 the last.